**Q: My pull request to the Anthropic Ruby SDK adds a feature behind a switch, plus a small new public option I didn't mention in the description. Will a reviewer care about either?**

The unlisted option will be flagged. REVIEW.md, the code review instructions in anthropics/anthropic-sdk-ruby, tells reviewers to report as Important, alongside functional bugs, any new public name, parameter or option that the PR description does not list.

For the switched feature, it depends on what happens when the switch is off. The same file has reviewers report as Important a behavior change that still applies with the PR's feature switched off. If your change alters behavior even for callers who leave the feature disabled, expect it to be raised.